The Messages API, the Claude Agent SDK, and Claude Managed Agents are the three paths for building with Claude. What separates them is how much control the developer keeps and how much of the implementation is offloaded to Anthropic. The Messages API gives the most control, Claude Managed Agents offloads the most, and the Claude Agent SDK sits in between.